Every Claude Code request at Mei-Ling's company passes through an internal proxy that the platform group runs. A colleague at another firm gets second-opinion checks from a stronger model, and she wonders whether her setup can too.

Those checks come from the advisor tool, a deprecated Claude Code feature that lets the main model consult a second model. Her proxy is an LLM gateway, which Claude Code reaches through the `ANTHROPIC_BASE_URL` environment variable. With such a gateway, the advisor's availability depends on whether the gateway forwards the request intact to the Anthropic API. The advisor is a server tool that runs on Anthropic's infrastructure.

The question for her platform group is therefore specific: does the gateway set in `ANTHROPIC_BASE_URL` pass Claude Code's requests to the Anthropic API unchanged? A gateway or upstream may also fail to recognize the advisor tool.